**Q: SEP-1865 is marked Final, so I figured it's the definitive, up-to-date reference for implementing MCP Apps. Can I just build from it?**

No. SEP-1865, created 2025-11-21, is the proposal for MCP Apps, the Model Context Protocol extension that lets servers deliver interactive user interfaces to hosts. Having reached Final status, it is preserved as a historical record of the design as it was accepted. Changes made to the protocol after finalization do not appear in it, so what you read there may differ from today's rules. The authoritative requirements are the current MCP specification and its changelog. Read SEP-1865 to understand the accepted design and its motivation, and implement against the current specification.